**Q: If all I give Claude is a dollar goal, where do the gift pyramid's numbers come from?**

They come from standard campaign math. When you ask for a gift pyramid in the Claude app (a campaign goal divided into tiers of gifts), Claude assigns roughly a third of the goal to the top one or two gifts. The remainder tapers down through five or six tiers. At each level it applies a prospect-to-gift ratio of 3-to-1 or 4-to-1, meaning three or four qualified prospects for every gift you need to close. A tier that calls for three gifts would therefore need nine to twelve prospects. These ratios are rules of thumb for the sector, and your organization's actual close rate may differ.